**Design note: handling organization-owned and member-owned Plugins in one data model**

An internal catalog built on the Plugins API (Claude Enterprise organizations only; unavailable to Claude Platform (Claude Console) organizations and those with HIPAA readiness enabled) should branch on the Plugin object's `owner` field before it reads anything about installation.

`owner` has two shapes. With `type: "organization"`, the Plugin lives in a plugin marketplace that the organization owns. With `type: "user"`, it lives in one member's personal plugin marketplace, and a `user_id` accompanies the type. Create Plugin (`POST /v1/organizations/plugins`) produces the organization-owned kind.

| Field | Organization-owned | Member-owned |
|---|---|---|
| `name` | Fixed for the Plugin's lifetime | Changes when the owner renames it in claude.ai |
| `organization_installation_preference` | The organization-wide setting | Null, because the Plugin has shares instead |
| `organization_installation_preference_inherited` | True while the marketplace default applies | Null |

**Keys.** Store records under `id`, which survives a member's rename. The lowercase `name` is unique only inside the marketplace given by `marketplace_id`, so it cannot identify a Plugin across marketplaces.

**Installation setting.** For an organization-owned Plugin, `organization_installation_preference` is what each member receives unless an RBAC Group that the member belongs to holds a setting of its own. The catalog should therefore label it as the organization-wide value and not as every member's effective one. The value comes either from the Plugin's own setting or from its marketplace's default, and `organization_installation_preference_inherited` is true for as long as the Plugin has no organization-wide setting of its own.

**Column type.** The named values are `required`, `auto_install`, `available` and `not_available`. A value that the API does not yet name is returned as stored, so an open string column is safer than a closed enum.